# The Warmup Breakout in Anthropic's Agent SDK Workshop

Anthropic's `agent-sdk-workshop` repository teaches agent building with the Claude Agent SDK, using Python files, in two styles. The first is the guided demo, in which a company-briefing agent is configured by flipping three booleans. The second is the set of breakouts, exercises in which the participant assembles an agent from parts. In a breakout there are three kinds of decision to make: which tool categories the agent gets, which sub-agents it gets, and what its system prompt says, since the prompt is edited directly.

The `00-warmup` breakout, titled "Warmup — The Bridge", sits between these two styles. It is the guided demo's company-briefing agent again, with the same task and the same companies, but put together the breakout way. Only the interface for configuring the agent is new.

Holding the task constant is deliberate. The warmup exists so that a participant can feel the move from a guided tour to Lego-style assembly while working in a domain that is already familiar. A new domain, such as customer support or SRE work, comes only afterwards, when the method of assembly is no longer new as well.

Five main breakouts follow the warmup, and the participant picks one of them:

- `chief-of-staff`
- `customer-support`
- `sre-agent`
- `account-intelligence`
- `freeform`

A typical path through the workshop therefore has three steps: the guided demo with its booleans, then `00-warmup` with the same briefing agent assembled from parts, then one of those five breakouts.